**What ongoing security operations does Anthropic expect once our Specialized Access product is running?**

Two continuing duties stand out for a Constrained Offering at the Specialized Access tier under the Anthropic Cyber Defender Program Requirements, part of the Cyber Verification Program: vulnerability management, and misuse logging and monitoring. Vulnerability management means a documented program that covers the offering and is consistent with industry standards. For misuse, you log each Program Model invocation so that it is attributable to the Approved End Customer and individual user, keep the logs for at least 90 days, monitor continuously, and attach a unique customer identifier to each request. When Anthropic sends a misuse or safety signal, begin review within 48 hours, then mitigate the activity and deliver a written disposition within 7 days.